An administrator wants colleagues to be able to ask Claude for help in Slack channels. While reviewing the company's Claude organization, she sees that customer-managed encryption keys (CMEK) are already configured for the Claude products in use there.

That setting rules out Claude Tag, the product that puts Claude in Slack channels, in this organization. Three configurations don't permit Claude Tag: Zero Data Retention (ZDR), CMEK, and Anthropic's HIPAA configuration for Claude Code and Cowork in local mode. Any one of them is enough to block it. If the company's other Claude products need such a configuration, she can ask the account team about a separate Claude organization to hold the Slack pairing. Claude Tag also requires a Team or Enterprise plan.